Finding out early that a research idea needs major revision beats finding out after 2 years of work. That view shapes the warning given to users before they begin the complete problem selection workflow: their assumptions will be challenged, their first idea may not survive unchanged, and nothing useful results without intellectual honesty and rigor. The warning appears in Phase 1 (Preparation) of Skill 9, the meta-framework of the scientific-problem-selection skill in Anthropic's Bio-Research plugin.